# Troubleshooting the Claude Cowork built-in browser

These entries cover the browser built into the Claude Desktop app for Claude Cowork. Claude in Chrome, the extension that works in your own Chrome browser, is the other way Cowork uses the web.

**The built-in browser doesn't appear.**
Confirm your plan and platform first. The feature is rolling out to Cowork in Claude Desktop for macOS, Windows and Linux (beta) on Pro, Max and Team plans, and on Enterprise plans where an owner has enabled it. The rollout is gradual, so check back in a few days. On Team and Enterprise plans, the organization's owner controls whether the built-in browser and Claude in Chrome are available, so contact your admin.

**The Preferred browser setting is missing an option.**
On a Team or Enterprise plan, ask your admin, because the owner decides which of the two browsers is available.

**Claude can't use the built-in browser from web or mobile.**
Make sure Claude Desktop is open and online. Your Cowork session runs in the cloud, but the browser lives in the desktop app. Steering a desktop-started task from Claude on the web or Claude Mobile works as long as the app stays open.

**Claude switched to the other browser.**
This is expected when your preferred browser isn't available: Claude tells you and continues with the other one.

**Claude stopped to ask about browsers.**
You requested a browser by name and it wasn't available. In that case Claude tells you and asks before using the alternative.

**Saved logins can't be imported from your browser.**
Import works from Chrome, Edge and Firefox on macOS, and from Firefox on Windows and Linux (beta). Safari isn't supported for import.